The Claude Code PowerShell installer downloads through .NET, and .NET validates TLS against the Windows certificate store. Behind a corporate proxy that performs TLS inspection, the proxy's CA certificate therefore has to be in that store. Ask your IT team to add it if it isn't there already, and then run the installer:

```powershell
irm https://claude.ai/install.ps1 | iex
```